**Q: The Microsoft Docs plugin for Claude is just a search box over the docs, right?**

Search is only one of its three core tools. The first tool is semantic search across Microsoft's documentation library. The second fetches a full documentation page and converts it to markdown. The third is a dedicated search for code samples, and it supports filtering by language. With the Microsoft Docs plugin, then, Claude can find relevant material on learn.microsoft.com, retrieve an entire page when the complete text is needed, and look separately for sample code in a particular language.